**`type`, `properties`, `required` and `additionalProperties` in a Claude structured outputs schema**

These four keywords make up a typical raw JSON schema for Claude structured outputs, which make Claude's response follow the schema. In a contact-extraction schema, `type` is `"object"`. `properties` declares `name`, `email` and `plan_interest` as strings and `demo_requested` as a boolean. `required` names all four fields, and `additionalProperties` is `false`. The schema is sent in `output_config.format` on the Claude API.

```json
{
  "type": "object",
  "properties": {
    "name": {"type": "string"},
    "email": {"type": "string"},
    "plan_interest": {"type": "string"},
    "demo_requested": {"type": "boolean"}
  },
  "required": ["name", "email", "plan_interest", "demo_requested"],
  "additionalProperties": false
}
```